Translucent's engineers use Claude Code to build an in-house marketplace of specialized internal agents, according to founder and CEO Jack O'Hara. Quoted in "The Claude Code guide for startups" (August 20, 2026), he said the agents are "organized by role, so engineering, delivery, and sales each get tools built for how they actually work." The guide placed his remark in its discussion of sharing skills across a team.